# Error entry: `linked_billing_required`

**Product:** Claude API, with Linked billing (Claude Platform OAuth, beta). On `/v1/messages`, a refused request carries its code in `error.details.error_code`.

**Meaning.** Anthropic has limited your organization to billing customers, and the request asked your own organization to pay.

**Requests that trigger it.** An operator normally has two ways to cover a customer's request, and a limited organization is refused on both. Each still names the customer's user profile in the `anthropic-user-profile-id` header, which the Python SDK sends from `user_profile_id`.

The first leaves `billing_policy` out, which makes the `user-profiles-billing-2026-10-01` beta header optional:

```python
import anthropic

client = anthropic.Anthropic()

message = client.messages.create(
    model="claude-opus-5-6",
    max_tokens=1024,
    messages=[{"role": "user", "content": "Hello, Claude"}],
    user_profile_id="uprof_01HV9Z",
)
```

The second sets `bill_to` to `"self"` and must include the beta header:

```python
message = client.beta.messages.create(
    model="claude-opus-5-6",
    max_tokens=1024,
    messages=[{"role": "user", "content": "Hello, Claude"}],
    betas=["user-profiles-billing-2026-10-01"],
    user_profile_id="uprof_01HV9Z",
    billing_policy={"type": "billing_policy", "bill_to": "self"},
)
```

**What doesn't help.** Switching from one of these forms to the other changes nothing, because both make the operator the payer. Naming a profile isn't enough either: the header decides whose usage the request counts in, not who is charged.

**What to do.** A limited organization must bill the customer. Send `billing_policy={"type": "billing_policy", "bill_to": "user_profile"}` with the beta header and the ID of the profile that holds the customer's connection. Verify that ID carefully, because naming another linked customer's profile bills that other organization with no error.